**The agent gets to the right answer with my skill, but it wanders around first. The output looks fine, so how do I find the problem?**

Read the execution traces. When you refine an Agent Skill, look at the steps the agent took and not only at its final output. Time lost on unproductive steps commonly has one of three causes. The instructions may be too vague, so the agent tries several approaches until one works. Some instructions may not apply to the task at hand, and the agent follows them regardless. Or the skill may present too many options without naming a clear default. Compare the detours in the trace against those three patterns, then revise the matching part of `SKILL.md`.